**Q: In what order does Claude's prompt cache read a request, and why would that order matter to me?**

The cache reads tools first, the system prompt second, and messages last. It compares that sequence with the cached prefix byte for byte, so the position of a change decides how much cache you lose. Everything after the first differing byte is invalidated.

An edit to a tool definition therefore invalidates the system prompt and the whole conversation, because both come later. An edit to the system prompt invalidates the messages that follow it. An edit to an early message invalidates the turns after it. The Claude API then bills the affected portion as a cache write instead of a cache read, and a write costs much more than a read.